**Why an unattended run stopped pausing on config folders**

Devon runs Claude Code in a throwaway container with permission prompts switched off. On an older build, the run still stalled whenever Claude wrote a new skill file or edited editor settings, and he had to come back and approve it.

The flag he uses, `--dangerously-skip-permissions`, was widened in two steps. Claude Code 2.1.121 (April 28, 2026) stopped it from prompting for writes to `.claude/skills/`, `.claude/agents/` and `.claude/commands/`. Version 2.1.126 (May 1, 2026) extended the bypass to `.claude/`, `.git/`, `.vscode/`, shell config files and other previously protected paths.

Updating to 2.1.126 therefore removed those pauses, but it also meant Claude could write to his Git directory and shell configuration without asking. One exception remained in that release: catastrophic removal commands still prompted as a safety net.